# Pull request: shared client settings for services on Claude Platform on AWS

**Summary.** Our services are written in several languages, and each should pass its region and workspace explicitly when it creates the Claude Platform on AWS SDK client (in beta). Values passed at creation override the `AWS_REGION` and `ANTHROPIC_AWS_WORKSPACE_ID` environment variables.

**Why these two settings.** The endpoints are the same ones the first-party Claude API serves. What differs is the base URL (hostname `aws-external-anthropic.{region}.api.aws`), the authentication method, and the `anthropic-workspace-id` header. The region feeds the first, and the workspace ID feeds the last.

| Language | Region | Workspace |
| --- | --- | --- |
| Python | `aws_region` | `workspace_id` |
| TypeScript, PHP | `awsRegion` | `workspaceId` |
| Go | `AWSRegion` | `WorkspaceID` |
| Java | `.region()` | `.workspaceId()` |
| Rust | `.region()` | `.workspace_id()` |
| C# | `AwsClientOptions.AwsRegion` | `AwsClientOptions.WorkspaceId` |

**Reviewer notes.**

- A client that finds no workspace ID fails with an error. It also fails when it needs a region and finds none.
- The `anthropic-workspace-id` header says which workspace a request targets. Inference and resource requests require it, including the Messages API, Models API, Files API and Claude Managed Agents endpoints. Admin API requests do not require it.
- This change adds no handling for `x-amz-security-token`. That header is needed on cURL calls made with temporary credentials (IAM roles, SSO, STS) and is omitted with long-term IAM user credentials. The SDK clients work out the right behavior from the credential source.